**Worked example: handling an unresponsive API in `find_available_rooms`**

The Claude Academy course on building an MCP server uses a room-booking server written with version 2 of the MCP Python SDK. Its `find_available_rooms` tool lists each available room's name and ID by calling the company's booking API:

```python
rooms = await api.get("/rooms")
```

The name `api` refers to the tool's connection to the booking API, which the `httpx2` library provides. The goal is to give Claude a useful message when that call gets no answer.

**Step 1: Pick the exception.** For the case where no response arrived, the tool catches `httpx2.RequestError`. Catching an exception means intercepting it in your own code.

**Step 2: Ask who can fix the problem.** The candidates are Claude, the person using Claude, or neither. An API outage falls under neither: the tool fails whatever Claude changes, and the staff member can't repair the API. The useful next step is for Claude to tell the staff member to try later.

**Step 3: Replace the exception with a `ToolError`.** A `ToolError` marks the result as failed and delivers your text to Claude.

```python
from mcp.server.mcpserver.exceptions import ToolError

# Inside find_available_rooms:
try:
    rooms = await api.get("/rooms")  # call the booking API
except httpx2.RequestError:  # no response arrived
    raise ToolError(
        "The booking API isn't responding. "
        "Tell the staff member to try again later."
    )
```

The first sentence of the message names the failure, and the second carries the next step chosen in step 2.